While setting up a nightly cleanup job, Priya clicked "always allow" on every prompt so that it wouldn't stall. Weeks later, the systems administrator wonders what exactly she agreed to, and she wants to take one approval back.

Her job is a local scheduled task in Claude Code Desktop, and the tool approvals she saved for it are listed in the **Always allowed** panel on the task's detail page. The panel lets her both see those saved approvals and revoke them.

Priya opens the **Code** tab, clicks **Scheduled** in the sidebar (**Routines** in apps showing the earlier name), and clicks the cleanup task. In **Always allowed** she reads through the approvals for this task and revokes the one she no longer wants. Allow rules from `~/.claude/settings.json` also apply to scheduled task sessions, so she checks that file as well.